Preparing to raise money, a chief executive has a shortlist of funds and little knowledge of them. She wants background on each one, a view of the rounds it has been part of, and some sense of where its attention is heading.

The Specter plugin for Claude, listed in the Claude marketplace under "Company discovery & research," includes three tools whose names begin with get_investor:

```
get_investor_profile
get_investor_funding_rounds
get_investor_interest_signals
```

By name, they concern an investor's profile, funding rounds and interest signals, which parallels her three questions. Specter's listing says the plugin lets users research investors with its proprietary data and live signals, and that it helps spot emerging investor interest. She can describe what she wants to know about each fund in plain English, directly in Claude.